Claude Desktop for Linux is Anthropic's desktop app for Linux systems, and it is in beta. It supports two distributions, Ubuntu and Debian, on two architectures, x64 and arm64. Anthropic says that support for additional distributions is coming in the future, without naming which ones.